**Does `model_request_failed_error` always mean async tools were refused?**

*Building an alert. Can I map this error type straight to "async tools not permitted"?*

No. In Claude Managed Agents (beta), other failed model requests carry the `model_request_failed_error` type as well. In a session with async tools, refusal is one cause to check: the Messages API can refuse async tools for the thread's model or for your organization.

When that's the cause, recover in two steps:

1. Interrupt the agent so that its open scripts end.
2. Create a new session without async tools. If the model was the reason, a new session with a supported model also works.

The error arrives as an event on the session's stream while the session runs.